Accepted but deprecated describes the status of `budget_tokens` on the Claude 4.6 models: a Claude API request with `thinking: {type: "enabled", budget_tokens: N}` goes through, yet the mode, extended thinking, is marked as deprecated there. Developers in this position should consider adaptive thinking, which lets Claude determine when and how much to think. The models concerned are Claude Opus 4.6 and Claude Sonnet 4.6. Claude Mythos Preview also accepts extended thinking and is likewise a candidate for the move.